Whether an investigation is attorney-directed is recorded as true or false in a field called `attorney_directed`. Beside it are fields for the matter name, slug, opened date, allegation, complainant (a name or role, or anonymous), respondent, conduct timeframe, investigation type (HR, financial, executive, whistleblower or other), status and last-updated date. An `issues` list is derived from the allegation, and two further lists begin empty:

```yaml
entries: []

evidentiary_gaps: []
```

The file holding all this, beneath the work-product header drawn from the plugin config, is `log.yaml`. Its template appears in the internal-investigation skill of the employment-legal plugin in Anthropic's claude-for-legal repository.